**Risk register: backup and restore work on a Kubernetes deployment**

This register covers self-hosted Claude Managed Agents on Kubernetes. Two extra databases appear in it. `<database>_restored` is the temporary database into which a backup test loads a backup. `<database>_upgraded` remains after a restore and retains what clients wrote between the backup and the restore.

| Trigger | Consequence | Control |
|---|---|---|
| A server is started on the `_restored` test database | The backup's unfinished turns run again, the server calls your inference provider and MCP servers, and stored files could be deleted if you use the Files API | Never start a server there, and drop the database when the test ends |
| The sandbox chart is deployed during a restore | Sessions created since the backup permanently lose their `/workspace` files, even with idle cleanup off | Copy needed files beforehand |
| `_upgraded` is dropped | Client writes from the gap are gone for good | Wait until you're sure that the records aren't needed |

The second trigger is a required restore step, so it can only be prepared for. Start any workers that you stopped, go to the top directory of the old release's archive, and run this once per environment with its own Helm release name, namespace, and sandbox values file. It restarts the dispatcher.

```bash
helm upgrade cma kubernetes/chart --namespace cma -f cma-values.yaml --wait
```

The third trigger can be postponed. When the decision is made, a database administrator connects to the `postgres` database and runs:

```sql
DROP DATABASE <database>_upgraded;
```